**Order of precedence after pressing `←`**

After you background a Claude Code conversation with `←` and dispatch new work from the agent view that opens (a research preview), two candidates can supply the new session's permission mode. The mode of the conversation you left is the fallback. Ahead of it comes a setting of the target directory, which has limits: `auto` or `bypassPermissions` counts only when set in `~/.claude/settings.json`, a `--settings` file, or managed settings, and project files cannot select a more permissive mode than the one you left. That setting is `permissions.defaultMode`.